**Project number and project ID in the EFS Connect storage dialog**

The project number and the project ID are separate inputs in the Claude Console's **Connect storage** dialog for Enterprise Frontier Safeguards (EFS, beta) on Google Cloud. The number comes first, alongside a new bucket name and a region, `us-east5` unless you pick another. After **Continue**, changing those three means deleting the storage destination and connecting it again. The ID comes later, under **Terraform**, where you download `customer-bucket-setup-gcs.tf` to an empty folder. Run the two `terraform` commands there; the dialog displays them with your own values.